Someone who has a sector or theme in mind and wants an overview of the industry, a view of the competitive landscape, a set of peer comps and a shortlist of ideas can find a plugin for that sequence in the Claude marketplace on claude.com. The sector or theme is the input, and those four pieces of research are the output. The plugin is named Market Researcher.